Switching between workspaces at the command line carries a risk for anyone offering Enterprise Frontier Safeguards (EFS) on Claude Platform: with the wrong workspace selected, a Messages API request may still go through, just without EFS. Under CLI sign-in, you pick the workspace by signing in under a profile for it and then activating that profile. Select it and verify the result with these two commands:

```bash
# Activate the profile signed in for the intended workspace
ant profile activate <profile>

# Confirm
ant auth status
```